Marta, a data analyst, keeps her settings file open in a second editor window so that she can tell Claude Code about the storage buckets her team trusts. She has already broken the JSON twice with a missing comma.

The Claude Code CLI has a built-in editor for this job. Auto mode routes tool calls through a classifier instead of showing routine permission prompts, and that classifier is guided by rules and by `environment` entries, which name trusted repos, buckets, and domains. Marta can view and edit both without opening a settings file:

1. Run `/permissions` in the CLI session.
2. Select the **Auto mode** tab.

The tab appears only when auto mode is available to her session, so its absence in the CLI points to availability. The desktop app is a separate case, because its `/permissions` has no **Auto mode** tab.